**Q: Is there a way to keep my Claude API prompt cache warm through a pause without paying for the 1-hour duration?**

Yes, a keep-alive request sent with `max_tokens: 0`. For pauses well short of an hour, this can come out cheaper than the 1-hour cache duration, whose writes cost 2x base input price instead of the default duration's 1.25x.

It can win, but it does not always. Cache-read rates differ by model, and the keep-alive's advantage is greater on models where cache reads are cheapest. Compare the two options using your model's current cache-read rate and the distribution of start-to-start gaps between your requests, remembering that generation time counts against the cache's lifetime.